**`Not delivered: this session keeps answering other sessions`**

This text is the start of a `SendMessage` result in Claude Code. `SendMessage` is the tool that Claude uses for cross-session messaging, which delivers text from one session to another. The result means that sending has paused after a long exchange between sessions:

```text
Not delivered: this session keeps answering other sessions
```

To resume sending, type a prompt in the session that shows the result. The pause is a property of the messaging channel and can occur wherever the feature runs.